**Creating and listing federation issuers in Go**

The collection path /v1/organizations/federation_issuers answers two verbs. POST adds a federation issuer and produces an `*anthropic.BetaFederationIssuer`, while GET produces a `*pagination.PageCursor[anthropic.BetaFederationIssuer]` of the organization's issuers. Neither call needs an issuer ID. In the Anthropic Go SDK, both are beta methods on `client.Beta.Organization.Federation.Issuers`: the POST is `New`, with `anthropic.BetaOrganizationFederationIssuerNewParams`, and the GET is `List`, with `anthropic.BetaOrganizationFederationIssuerListParams`.

```go
// newParams: anthropic.BetaOrganizationFederationIssuerNewParams
issuer, err := client.Beta.Organization.Federation.Issuers.New(ctx, newParams)

// listParams: anthropic.BetaOrganizationFederationIssuerListParams
page, err := client.Beta.Organization.Federation.Issuers.List(ctx, listParams)
```